A support engineer named Tomás is deep in a Slack thread about an odd export failure. His habit is to copy the discussion somewhere else, dig through the code, and paste his findings back later, by which time half the participants have lost track.

With Claude Tag, a GitHub request is just a Slack message, and it belongs in the channel or thread where the question already lives. Tomás writes there:

```text
@Claude in acme/data-pipeline, how does the export retry logic decide when to give up? Name the files involved.
```

Claude clones the repository into an isolated workspace, posts its progress in that same thread, and delivers the result there too. Everyone who was following the discussion sees the work and the answer in one place. The repository must be one that an admin granted for the channel.